An online furniture retailer reconnects a product-description generator before a catalog refresh and deliberately picks the no-limit option, expecting unrestricted spending. The generator's developer is asked to confirm that this removed every ceiling.

She can't confirm it. The retailer pays through Linked billing, a beta feature of Claude Platform OAuth, where a spend cap limits what an app can bill a customer each month. On the approval page, **Continue without a limit** only means that no new cap gets saved. If the retailer saved a cap for this app earlier, that cap remains in force. If it never did, its default cap applies. Different rules for caps while testing apply until the app is live. To adjust the amount, the retailer uses its Linked platforms page at https://platform.claude.com/keys/linked-platforms.